# Searching uploads for unannounced flavor names

A snack maker wants to stop documents that mention unannounced flavors from reaching Claude. The developer runs a keyword search over the request body and never gets a hit, because he expected readable text.

With Inference hooks file checks (beta, Claude Enterprise organizations only), the AI security server receives a file frame for each covered upload. When `content.type` is `base64`, `content.data` holds the whole file as the upload route received it, in padded base64 per RFC 4648 section 4. The server decodes it first, here in Python:

```python
import base64

content = frame["file"]["content"]  # frame: the parsed request body
if content["type"] == "base64":
    raw = base64.b64decode(content["data"], validate=True)
```

Extracting text from `raw` is the server's next job. Those bytes are what the caller sent, unchecked. They can be malformed or built to harm a parser, so the extraction step must treat them as hostile input.